Before a budget meeting, an operations lead at a drug developer needs actual numbers on whether AI agents speed up regulated scientific work. Anthropic's customer case study on Bluenote, a company that builds life sciences agents with Claude, reports two figures he could cite. The first concerns writing: Bluenote's Claude-powered agents accelerated the production of regulatory and compliance documents by 50-75%. The second concerns science at the bench and the desk: the agents enabled scientists to parse complex protocols and execute their analyses 10x faster. He should keep the two separate on his slide, because the percentage range applies to document production and the tenfold figure applies to protocol parsing and analysis. Both should be attributed to the Bluenote case study as results reported for that company's agents.